**Q: I'm brand new to Claude Cowork. What does handing it a task look like from start to finish?**

Delegating a task to Claude Cowork follows a four-step loop. First, you write the prompt. Second, you answer the clarifying questions Claude asks before it starts working. Third, you watch its plan and progress and steer mid-task if the work drifts. Fourth, you review the finished deliverable, meaning the file or other artifact that Claude produced.

The rhythm differs from prompting a chatbot. It is closer to briefing a smart colleague who is about to disappear into a task and come back with something done, so most of your effort goes into the briefing at the start and the review at the end.